# Walkthrough: one property through a Claude fire risk assessment

An insurer has a satellite photo of a house surrounded by trees and wants a wildfire rating without dispatching an inspector. Claude Academy's course on Claude with Google Cloud's Vertex AI uses this home insurance case to show Claude's vision at work. The features of interest are branches hanging over the residence, tightly packed trees close to it, and access routes that would be hard for emergency services.

**The request.** An image conversation runs like a text-only one. The insurer's server sends a user message with an image block for the photo and a text block for the instructions, and Claude replies in text.

**The image's token count.** An image counts as ⌈width / 28⌉ × ⌈height / 28⌉ tokens, where the brackets mean rounding up. A 1000 × 1000 photo comes to 36 × 36, or 1,296 tokens.

**The instructions.** In place of "provide a fire risk score", the text block lists five steps:

1. Locate the primary residence, such as the largest roofed structure, and distinguish it from garages, sheds and pools.
2. Estimate how much roof the overhanging branches cover (0-25%, 25-50%, 50-75%, 75%+).
3. Assess fire risk, including ember catch points and branches bridging wildland vegetation to the structure.
4. Identify defensible space, noting continuous canopy and fuel ladders, which are vegetation that can carry fire from ground to tree to roof.
5. Assign a rating from 1 (Low Risk) to 4 (Severe Risk) using criteria defined for each level.

The prompt asks for one sentence per step, then the number. In the course's test, a heavily wooded property correctly received "3 (High Risk)" because of significant overhang and connected canopies.